Someone looking for GAAP presentation requirements under ASC 220/210/230, common period-end adjustments, or formats for a balance sheet and a cash flow statement can find them as supporting reference material in one skill from Anthropic's `knowledge-work-plugins` repository. That same skill devotes its guided workflow to a different statement, the income statement. It is the finance plugin's `financial-statements` skill, invoked with the `/financial-statements` command.